**New to Claude Enterprise. What's actually on the Settings > Usage screen?**

With a usage-based seat on a Claude Enterprise plan, Settings > Usage (on the web or in Claude Desktop) includes your spend this month, any monthly spend limit that has been set for you, and when it resets. It also shows how this month's requests divide up by product and by model. A list of devices signed in to your account appears there too, and you can use it to sign out of other browsers and apps.

The product and model shares depend on Member analytics, an organization-wide toggle. If your organization has switched it off, those shares are hidden, while your monthly spend, spend limits, and signed-in devices remain visible.